Adjusting one matching condition on a workload identity federation rule means sending the complete set of conditions again, since the Claude API swaps out the entire object. The same whole-object replacement applies when the rule is pointed at a different service account, currently the only kind of target. In the beta Update Federation Rule request these two objects are `match`, whose populated matcher fields must all pass, and `target`. Moving the rule to another issuer is not possible, because `issuer_id` cannot be changed.